**Q: I'm new to this. How could Claude help me tell whether people feel good or bad about a particular stock?**

One route is the Alpha Vantage MCP Server from the Claude marketplace, which has features for market positioning and sentiment analysis. It scores news sentiment by ticker, so coverage of a specific stock gets a sentiment score. It also analyzes options data: options chains (the lists of option contracts available for a security), put-call ratios (puts compared with calls) and volume/open-interest ratios (contracts traded compared with contracts still outstanding). The news scores reflect what is being written, while the options ratios reflect how traders are positioned.